Simplifying technology and empowering creators is Hostinger's long-term mission, and the company regards its partnership with Anthropic as central to it. Each time Claude's capabilities advance, Hostinger's team explores opportunities for new features, according to Anthropic's case study. One example it gives is an AI marketing assistant for designing and writing polished, mobile-ready emails, named Hostinger Reach.